Width and height alone give the byte size of each plane in a Zoom raw video frame on Linux, since the Zoom plugin's guide says the data is planar, contiguous and free of strides. `GetStreamWidth()` and `GetStreamHeight()` return those dimensions. From `GetYBuffer()` you read width × height bytes, and from each of `GetUBuffer()` and `GetVBuffer()` you read half the width times half the height:

```cpp
outputFile.write(data->GetUBuffer(), (width / 2) * (height / 2));
```

This is the YUV420 (I420) format, delivered by the Zoom Meeting SDK for Linux as `YUVRawDataI420`.